Launch is two days away for a product-catalog copywriter that online retailers use, and it reaches Claude through Amazon Bedrock, Vertex AI and Microsoft Foundry. Every retailer has been registered in the company's Claude API organization as a user profile, the record that ties requests to one end customer. The code that tags each call is ready to merge.

One step has to come before any profile ID is sent: linking each cloud account to the organization where the profiles were created.

- Amazon Bedrock: link the AWS account.
- Vertex AI: link the Google Cloud project.
- Microsoft Foundry: link the organization that holds the Foundry resource. Only deployments hosted on Anthropic qualify.

The ID then travels in the `anthropic-user-profile-id` header. Bedrock differs: it takes a top-level `user_profile_id` body field, only on the models and endpoints that accept it, and elsewhere it can return a 400.